Over several years, a solo developer has piled add-ons into his RPG Maker MV project, and after the latest one his battle menu behaves oddly. He no longer remembers what half of them are for, and he wonders whether two are clashing or whether they sit in the wrong sequence.

These add-ons are RPG Maker plugins, and `/plugin-audit` is the command that examines them. It belongs to RPG Maker Helper by oasis-b, which is itself a plugin for Claude, listed in the Claude marketplace. He runs:

```
/plugin-audit
```

The command checks RPG Maker plugin order and conflicts, and it sums up what each plugin does. The order and conflict checks address his two suspicions, and the summaries cover the plugins he has forgotten. Because RPG Maker Helper is read only, reordering or removing anything remains his own job.